**How Claude Academy's "Claude Code in action" course is organized**

Claude Academy offers a course on Claude Code called "Claude Code in action". Its material is divided into four teaching sections, and a quiz follows them. In order, the sections are "Steer the work", "Configure Claude", "Automate repeat work" and "Verify and share".

The opening section, "Steer the work", consists of a single lesson titled "Steering long sessions". It is the only section in the course with just one lesson, so a learner who starts at the beginning meets that lesson first and then moves straight on to configuration.

"Configure Claude" comes second and has the most lessons of any section, four in all. They are listed in this order: "A CLAUDE.md that follows", "Verification skills", "Permission modes" and "Hooks". A learner who wants the Claude Code lessons on CLAUDE.md, permission modes or hooks will find all of them in this one section.

Together, the first two sections account for five of the course's lessons. "Automate repeat work" and "Verify and share" follow them, and the quiz comes after all four teaching sections.